**Q: Monorepo, lots of nested `src` folders. Which Claude Code allow rule covers them all? And do patterns generally change depth between allow and deny?**

Use `Edit(**/src/**)`, which matches a `src` directory at any depth in allow, ask and deny rules alike.

```json
{
  "permissions": {
    "allow": ["Edit(**/src/**)"]
  }
}
```

Depth changes with rule type for just one shape in Claude Code: a relative pattern with a single directory before `/**`, such as `src/**`, which matches only `<cwd>/src` as an allow rule and any depth as a deny or ask rule. All other shapes are consistent across rule types. `Edit(/src/**)` and `Edit(src/components/**)` match only at their anchored location, so `Edit(/src/**)` covers `src/app.ts` but never `vendor/pkg/src/lib.js`.